Twenty end customers awaiting zero data retention (ZDR) approval mean twenty separate lookups for a platform on the Claude API. End customers here are the platform's customers who applied to Anthropic for ZDR, each with a user profile. Because the call that lists user profiles doesn't include the approval status, the platform retrieves the profiles one ID at a time. With the Anthropic Python SDK, that is a loop over `client.user_profiles.retrieve`, printing or reading `profile.programs` on each pass:

```python
client = anthropic.Anthropic()

for profile_id in profile_ids:
    profile = client.user_profiles.retrieve(profile_id)
    print(profile.programs)
```